Amara writes grant proposals, and a co-author who is an editor of her budget summary artifact published corrections this morning. Amara then asked Claude Code to add a new cost table. Claude stopped after this line:

```text
Not published: Claude sent its changes again over the same file after a newer version of the artifact turned them away. Claude needs to work from that newer version first.
```

The last sentence decides her next step. When the message ends with `Claude needs to work from that newer version first` and Claude has halted, the request has three parts: get the artifact's current version, merge the changes into it, and publish again. Amara types, "Fetch the current version of the artifact, merge in the cost table, and publish." The same step applies when the line begins `Not published: Claude sent the same content again` and carries that ending.